**Is Claude Fable 5.2 any cheaper than Fable 5.1 for batch jobs? And since Mythos shows matching numbers, can I just swap it in?**

Yes, it is cheaper. On the Batch API, Claude Fable 5.2 costs $4 per million input tokens and $20 per million output tokens, while Claude Fable 5.1 and Fable 5 cost $5 and $25. The Mythos rates line up with those: Claude Mythos 5.2 is $4 / $20, and Mythos 5.1 and Mythos 5 are $5 / $25.

Swapping in Mythos depends on access. The Mythos models are limited-access, available only to organizations verified through one of Anthropic's verification programs, such as the Cyber Verification Program. To request access, your organization applies to the program that covers its use case.